A video-game studio runs a lead agent that hands localization tasks to helper agents. The producer wants a board showing when each helper begins and when one is waiting, but the studio currently tracks only the job as a whole.

Claude Managed Agents (beta) has webhooks for multiagent threads. `session.thread_created` fires when a new thread opens, which happens when an additional agent called by the session's agent starts work, or when the session's advisor is being consulted. `session.thread_idled` fires when an agent in a multiagent interaction is waiting for input.

The studio subscribes to both, adds a row on creation, and marks it as waiting on the idle event. If it later uses workflow runs, the same subscription applies: these two events, along with `session.thread_terminated`, also fire for each thread of a workflow run.